`sshClientPath` names the SSH client that Claude Desktop uses for its connections. When a Windows device gets this key from the Enterprise Admin Console, the named client makes the connection only if it is Microsoft's OpenSSH. The combination with `sshTransport` matters: when that key is set to `system-openssh`, SSH connections fail under any client other than Microsoft's OpenSSH.